**New to this: no workspace uses our EFS bucket anymore. Can I cut off Anthropic's access now?**

Not yet. With Enterprise Frontier Safeguards (EFS, in beta), a customer-owned Amazon S3 bucket that has been detached from every workspace has the status `draining`. During that time, keep the bucket, and keep Anthropic's access to it, until the delete of its External Storage finishes. The External Storage is Anthropic's record of your bucket, and you can delete it through the Admin API.

Some organizations can't perform that delete. On Claude Platform on AWS, for example, you can't delete one once a workspace has used it. If the delete isn't possible for you, talk to your Anthropic account team before you remove Anthropic's access.